Anthropic's standard rate limit headers are absent from Claude in Microsoft Foundry responses. These nine are not included:

- `anthropic-ratelimit-tokens-limit`
- `anthropic-ratelimit-tokens-remaining`
- `anthropic-ratelimit-tokens-reset`
- `anthropic-ratelimit-input-tokens-limit`
- `anthropic-ratelimit-input-tokens-remaining`
- `anthropic-ratelimit-input-tokens-reset`
- `anthropic-ratelimit-output-tokens-limit`
- `anthropic-ratelimit-output-tokens-remaining`
- `anthropic-ratelimit-output-tokens-reset`

An application on Foundry cannot read its token limits from these headers. Rate limiting there is managed with Azure's monitoring tools instead.